Marcus is building a toolbar for an online book club's video room. It has buttons for the camera, mute, screen sharing, chat and recording, and he also has to show members' video. He needs to know which object each action should call.

In the Zoom Video SDK for Web, as the Zoom plugin's "Singleton Hierarchy: Navigation Guide" lays it out, each task is reached by navigating from the client. Camera, audio, video attachment and screen sharing go through the media stream. Chat and recording each have their own feature client.

```js
const stream = client.getMediaStream();
stream.startVideo();                  // start the camera
stream.muteAudio();                   // mute audio
stream.attachVideo(userId, quality);  // attach video
stream.startShareScreen(canvas);      // start screen share

const chatClient = client.getChatClient();
chatClient.send(message);             // send chat

const recordingClient = client.getRecordingClient();
recordingClient.startCloudRecording(); // start recording
```

Here `client` is the `VideoClient` that `ZoomVideo.createClient()` returns.